**We're a Claude Enterprise org with ZDR for Claude Code. I read that keys and ZDR conflict. Must we drop ZDR before setting up CMEK?**

No. On Claude Enterprise, an organization can use customer-managed encryption keys (CMEK) and Claude Code zero data retention (ZDR) together, so your Claude Code ZDR can stay in place.

The conflict you read about applies to a different product. On Claude Platform, CMEK and legacy zero data retention (Legacy ZDR) can't share a workspace, and a key goes only on a workspace with Standard data retention (30 days) or one using Enterprise Frontier Safeguards (EFS, in beta). That workspace rule belongs to Claude Platform and doesn't describe your Claude Enterprise setup.